**Review notes: a role plan for Inference hooks**

These notes review a plan for Inference hooks, the Claude Enterprise feature that holds prompts and tool calls for a verdict from the organization's AI security server. The plan reads: "Exclude the built-in Owner role, keep our custom Support role excluded, and set **Inspect** to **Only selected roles** with our custom Pilot role. Our custom role with **All capabilities** will be inspected automatically."

**Owner can't be excluded.** Exclusions accept only custom roles that the organization created. Even then, a member escapes inspection only when set to **Custom roles**, and the exclusion covers that user's interactive sessions. Whoever edits the list needs identity management permission.

**The two modes can't be combined.** Support has to be removed from the excluded roles before **Inspect** moves to **Only selected roles**.

**Nothing is inspected automatically.** A custom role whose **Capability access** is **All capabilities** or **All generally available** must be selected like any other. Verify also that Pilot is assigned to at least one member set to **Custom roles**; if no such member holds any selected role, no one is inspected.

**If the team keeps exclusions instead,** note the effect on file checks (beta). With **Check files** on, a Support member who is left out gets no file check and isn't subject to the organization's size limit.

**Add a rollback line.** Turning **Limit by role** off restores inspection of everyone. Once confirmed, it also removes all excluded roles.

**Add an audit line.** The Activity Feed logs exclusion edits as `rbac_role_permission_added` and `rbac_role_permission_removed`, and it also records changes to **Inspect** and the inspected roles.